**Q: I believe the Bird plugin for Claude has tools for contact properties as well as for contacts, including a way to unarchive a property. Have I got that right?**

You have. Among the tools listed for Bird in the Claude marketplace, two are for contacts:

```
contacts_create
contacts_batch
```

Six more are for contact properties:

```
contact_properties_create
contact_properties_get
contact_properties_list
contact_properties_update
contact_properties_archive
contact_properties_unarchive
```

Archiving and unarchiving are a pair, `contact_properties_archive` and `contact_properties_unarchive`. The prefixes differ: contact tools begin with the plural `contacts_`, while property tools begin with `contact_properties_`. Bird says its tools are generated from its live API, so your client shows the current list.